A property's `description` string inside a tool's `input_schema` carries the guidance on values in the April 2024 Claude Cookbook recipe "Extracting structured JSON using Claude and tool use". The Python tool definitions use it for score ranges ("0-100 (inclusive)"), length limits ("One or two paragraphs max.") and example values ("PERSON, ORGANIZATION, LOCATION"). Two properties of the `print_summary` tool show this:

```python
"summary": {
    "type": "string",
    "description": "Summary of the article. One or two paragraphs max.",
},
"coherence": {
    "type": "integer",
    "description": "Coherence of the article's key points, 0-100 (inclusive)",
},
```